A developer adding a "what is this rock?" button to a geology field-trip app searches the Anthropic Python SDK for a dedicated picture-upload method. Until now, every message that the app sent was a plain string.

Vision in the Claude API goes through the ordinary `client.messages.create` method. What changes is the user message's `content`, which becomes a list of content blocks, each a dictionary with a `type`. An `image` block carries the picture in its `source`, and a `text` block carries the question:

```python
response = client.messages.create(
    model="claude-opus-5-6",
    max_tokens=16000,
    messages=[{
        "role": "user",
        "content": [
            {"type": "image",
             "source": {"type": "url", "url": "https://example.com/image.png"}},
            {"type": "text", "text": "What kind of rock is this?"}
        ]
    }]
)
```

Here the `source` points to a web address. It can instead hold base64-encoded data, which suits a photo stored as a local file.